**Two hosts must accept Anthropic's traffic**

Letting Anthropic's outbound (egress) IP range reach an MCP server isn't always enough for a Claude connector. If OAuth authorization runs on a separate host with its own CDN or web application firewall, that second host has to be reachable from the same range. The reason is that Claude, after fetching protected resource metadata from the MCP server, makes a second round of discovery requests. Their target is the host named in `authorization_servers`.